**Paused or cut off: the same call**

A response that stopped with `pause_turn` and a response whose stream broke midway are different events on a Claude message thread (beta), yet the SDK thread helper answers both with one call. The paused response needs resuming. The broken turn needs resending, and the application has to ask for that because no automatic retry happens. In either case, call the helper's send method and pass it no messages: `send_message()` in Ruby, `Send()` in C# and Go, and `send()` in the other SDKs.